**We blocked `CreateBatchInference` on a role to freeze its Claude usage on Claude Platform on AWS, yet it can still send Messages requests. Why?**

You denied one of two independent actions. `CreateBatchInference` authorizes `POST /v1/messages/batches`, while `CreateInference` authorizes `POST /v1/messages`. A deny on either leaves the other untouched, whichever way round you do it. To prevent all model calls, name both in the deny:

```json
{
  "Version": "2012-10-17",
  "Statement": [
    {
      "Effect": "Deny",
      "Action": [
        "aws-external-anthropic:CreateInference",
        "aws-external-anthropic:CreateBatchInference"
      ],
      "Resource": "*"
    }
  ]
}
```

This blocks synchronous and batch model calls alike. A Deny-only policy grants no permissions on its own, so anything else the role does still comes from its Allow policies.